**A 45-second wait with no explanation when a Claude Code background service dies at startup**

Current Claude Code releases quote the background service's own error line when that service, the host for background sessions, exits before accepting connections. Older releases behaved differently: you waited 45 seconds, and then got a failure that contained none of the service's error output. That older behavior applied before v2.1.246, and the text it produced was `background service did not become reachable within 45s`.